Every check came back clean for Kwame's first plugin, a helper for summarizing sales calls. He told his coworkers to go add it on claude.ai, and none of them can find it.

Passing isn't the same as being live in Anthropic's directory. A version that passes every check isn't live until it's published. When the first version passes, Kwame opens the plugin from **Submissions** in the developer portal at claude.ai/directory/manage and selects **Publish** on the plugin's page.

What happens next depends on the publish setting Anthropic applied, shown in the **Auto-publish** row on the **Overview** tab. Under one setting the first version goes live when he selects **Publish**, and under another a reviewer publishes it. The GitHub repository must also be public before publishing. Once listed, people can use the plugin in chat, Cowork, and Claude Code.